An office operations manager has just received access to an AI tool and is tempted to hand it a task straight away and sort out the preferences later. Jon Blackwell, Manager of Business Systems at HubSpot, advised otherwise in Anthropic's Q&A on Claude Cowork, which gives Claude access to local files and lets it complete tasks autonomously. "Don't skip the setup," Blackwell said. The upfront steps Blackwell listed were to establish your connections, identify relevant pre-built skills, configure settings that fit your workflow, and build out a thorough personal context file. The reason given was that the more context Claude has, the more useful its outputs will be. Blackwell suggested thinking of it "less like configuring software and more like onboarding a new teammate."